Students using a chemistry tutoring app often walk away for half an hour between questions, and the developer worries about paying for all that silence. The app is built on Claude Managed Agents, where session runtime costs $0.08 USD per session-hour, is measured to the millisecond, and accrues only while the session's status is `running`.

A session waiting for the next message or for a tool confirmation is `idle`, and `idle` time doesn't count. Time spent `rescheduling` or `terminated` doesn't count either. A session that spends 30 minutes `running` and 90 minutes `idle` costs $0.04 USD in runtime, plus tokens. One caveat matters: a session with async tools stays `running` while other work continues, even when a tool call awaits an answer. On Amazon Bedrock, AWS bills sessions and this rate doesn't apply.